A public library's catalog team wants an AI helper that cleans up duplicate book records. Their Java developer pictures it as one call: open a conversation, name a model, start working. The call has nothing to attach to, and she can't see what is missing.

In Claude Managed Agents, which the Java SDK exposes under `client.beta()`, a session needs an agent that already exists. The agent is the persistent, reusable definition, so it comes first:

```java
var agent = client.beta().agents().create(AgentCreateParams.builder()
    .name("Catalog Cleaner")
    .model(BetaManagedAgentsModel.of("claude-opus-5-6"))
    .system("You merge duplicate library records.")
    .build());
```

Only then does she call `client.beta().sessions().create`. The session can point to the agent in two ways: by ID with `.agent(agent.id())`, or through the typed builder `BetaManagedAgentsAgentParams.builder()...build()`. In production, the agent creation runs during setup, and the stored ID is what each session receives.